**Q: Since code execution keeps my big spreadsheets out of the prompt, the sandbox side is free, right?**

Only up to a point. On Claude Platform, code execution sandbox container time comes with a free allowance, and usage beyond it is billed hourly. Mounting a spreadsheet through the Files API and letting Claude compute over it does remove the table's tokens from context, but container time is a separate charge that belongs in the comparison. Weigh the input tokens saved against any billable container hours, and judge the result as cost per completed task. If the job involves nothing to extract or compute, the round-trip adds tokens too, so the sandbox isn't worth using there. Current rates should come from Anthropic's Pricing page.